**Classifying how far a plugin version extends**

To judge a plugin version's footprint on members' machines and beyond, start with what it declares. An MCP server, a CLI, or anything that counts as one makes the version `remote`, whatever else it holds. Failing that, a privileged condition such as a hook, or one the server cannot exclude, makes it `privileged`. What remains is `contained`, usually a plugin made of skills, commands, and agents whose files trigger no such condition. The Plugins API for Claude Enterprise organizations reports this one-value classification as `reach`.